# Error reference: five failures in a Managed Agents async tools client

Not every failure should stop a Python client that drives a Claude Managed Agents session created with `async_tools={"type": "enabled"}`. Each entry names a failure and the response that fits it.

**The approval code raises.** A tool-use event with `evaluated_permission` set to `ask` still needs an answer. Catch the exception and deny:

```python
{"type": "user.tool_confirmation", "tool_use_id": call.id, "result": "deny"}
```

The only other value of `result` is `"allow"`. An approval function that runs unattended should deny as well.

**A custom tool raises.** Report the failure to the agent, which reads the text:

```python
try:
    text, is_error = run_custom_tool(call) or "(no output)", False  # your own code
except Exception as error:
    text, is_error = f"{call.name} failed: {error}", True
```

Send `text` as a text block in the `content` of a `user.custom_tool_result` event, with `custom_tool_use_id` set to `call.id` and with the `is_error` flag.

**A `session.error` event arrives.** Print `event.error.message` and continue reading. The agent calls its tools from scripts that run on Anthropic's servers, and those scripts can stay open after the error.

**The stream fails or ends early.** Wrap the connection in `while True`, sleep 1 second and reconnect. Only four status codes are treated as final:

```python
except anthropic.APIError as error:
    if getattr(error, "status_code", None) in (400, 401, 403, 404):
        raise
```

Any other `anthropic.APIError` leads to another attempt.

**A custom call has an unexpected permission.** When an `agent.custom_tool_use` event carries an `evaluated_permission` other than `ask`, `allow` or `deny`, don't run the tool. Raise an error that names the event ID and the value.